Marek spent years as an engineer at a logistics firm, where shortcuts were tidied up in a cleanup sprint. Building his own first product with AI agents, he expects to do the same.

Anthropic's Founder's Playbook for AI-native startups agrees with him only in part. It says some technical debt is appropriate at the minimum viable product (MVP) stage, provided it is managed before scaling, because it builds gradually and can be cleared over time or in a dedicated sprint. AI technical debt, the playbook says, compounds.

The cause is missing documentation. Without specs and architectural constraints written somewhere the AI can read, each session re-derives foundational decisions from scratch, and those decisions drift. The resulting codebase has no coherent mental model behind it, because the pieces were never designed to fit together, and the problem tends to surface late. Marek's protection is to write the specs and constraints down first.